Expense reimbursement, journal entries, trial balances and transaction registration are among the freee tasks listed for one Claude skill, together with attendance time-clocking, pay slips, employee management, man-hour registration, quotations and sales management. The skill whose description includes these tasks is freee-api-skill, which comes with freee's official plugin in the Claude plugin marketplace.